**Could someone spell out, in order, what to check when Compliance API Delete project gives back anything other than 200?**

For a claude.ai project in the new projects experience (Claude Enterprise), go down this list and act on the first item that fits:

1. The response has the `x-should-retry: false` header: don't repeat the call.
2. The call timed out or returned a 5xx status: repeat it with backoff, meaning longer waits between attempts.
3. The status is 429: wait at least the number of seconds given in `retry-after`, then repeat. If the 429 comes back again, back off.

Order matters because one response can match two items. A 503 that includes `x-should-retry: false` matches both the first and the second, and the first one decides, so you don't retry it.